Each of the two web tools in the Claude Managed Agents (beta) agent toolset has its own on/off flag in the Java SDK. A value of `false` disables the tool and `true` enables it. For `web_search` the flag is set on `BetaManagedAgentsWebSearchToolConfigParams`, and for `web_fetch` on `BetaManagedAgentsWebFetchToolConfigParams`. Both objects reach the toolset builder through `.addConfig(...)`. General-purpose and open-ended jobs keep both at `false`.

```java
var noSearch = BetaManagedAgentsWebSearchToolConfigParams.builder().enabled(false).build();
var noFetch = BetaManagedAgentsWebFetchToolConfigParams.builder().enabled(false).build();

var toolset = BetaManagedAgentsAgentToolset20260401Params.builder()
    .addConfig(noSearch)
    .addConfig(noFetch)
    .build();
```